Two questions call for two different logs when an organization runs customer-managed encryption keys (CMEK) on Claude Platform. For independent confirmation of how Anthropic has been using the key, look at the usage patterns in the cloud key management service (KMS) audit log. For a record of individual human views of covered content by Anthropic personnel, which key caching keeps the KMS log from reliably showing, use the Access Transparency feed.